Claude Tag keeps the secret of a Bundle credential away from Claude. A Bundle credential is what lets Claude call an outside service from Slack, and its secret is not handed to Claude or included in any response from the Claude Tag API (beta, Claude Enterprise organizations only). One exposure remains: Claude reads what the outside service sends back, so a service that repeats the secret in its response reveals it to Claude.